With its prototype working, a dairy distributor's restocking agent is ready for two next steps: giving it logins for the supplier tools it uses, and rolling it out for regular use. The developer has blocked out time to find the additional preview flags that these steps surely require.

No additional flags exist for them. In Claude Managed Agents, which is in beta, Vaults, Credentials and Deployments all fall under `managed-agents-2026-04-01`, the same beta header that enables Agents and Sessions. The Anthropic SDK sets it automatically on `client.beta.vaults.*`, `client.beta.deployments.*` and `client.beta.deployment_runs.*` calls, so the developer writes those calls without any header code. Over raw HTTP, the request sends `anthropic-beta: managed-agents-2026-04-01`.

Memory Stores is the Managed Agents feature with a different header: its endpoints use `agent-memory-2026-07-22`.